Poppler utilities, namely `pdftotext` and `pdftoppm`, handle PDF processing together with `qpdf` in a Claude Managed Agents (beta) cloud sandbox, the Linux container Anthropic manages for `cloud` environments. TeX Live covers typesetting and brings the commands `pdflatex`, `xelatex` and `latexmk`. For optical character recognition (OCR), the sandbox has `tesseract`, and the language data that comes with it is English.